# Annotated Listing: A Scheduling Puzzle Sent to Claude Opus 5.6 From Java

The listing below uses the Claude API Java SDK to send a reasoning problem and print the result. Numbered comments match the notes that follow.

```java
import com.anthropic.client.AnthropicClient;
import com.anthropic.client.okhttp.AnthropicOkHttpClient;
import com.anthropic.models.messages.ContentBlock;
import com.anthropic.models.messages.MessageCreateParams;
import com.anthropic.models.messages.OutputConfig;
import com.anthropic.models.messages.ThinkingConfigAdaptive;

AnthropicClient client = AnthropicOkHttpClient.fromEnv();

MessageCreateParams params = MessageCreateParams.builder()
    .model("claude-opus-5-6")
    .maxTokens(16000L)
    .thinking(ThinkingConfigAdaptive.builder()              // (1)
        .display(ThinkingConfigAdaptive.Display.SUMMARIZED) // (2)
        .build())
    .outputConfig(OutputConfig.builder()
        .effort(OutputConfig.Effort.XHIGH)                  // (3)
        .build())
    .addUserMessage("Order five jobs on two machines to finish earliest: 3, 5, 2, 7 and 4 hours.")
    .build();

for (ContentBlock block : client.messages().create(params).content()) { // (4)
    block.thinking().ifPresent(t -> System.out.println(t.thinking()));
    block.text().ifPresent(t -> System.out.println(t.text()));
}
```

**(1)** The built `ThinkingConfigAdaptive` goes straight into `.thinking(...)`, because the builder has an overload for that class and no union wrapper is needed. Adaptive thinking lets Claude determine when and how much to reason.

**(2)** Opus 4.7+ models, Opus 5.6 among them, return empty thinking text by default. `SUMMARIZED` asks for a summary.

**(3)** Effort together with adaptive thinking gives control over the trade between cost and quality. `OutputConfig.Effort` offers `LOW`, `MEDIUM`, `HIGH`, `XHIGH` and `MAX`, so changing this one constant adjusts the request.

**(4)** The response is a series of content blocks. For each one, the loop prints the reasoning through `t.thinking()` if it is a thinking block, and the answer through `t.text()` if it is a text block.